**`ENABLE_TOOL_SEARCH` on Azure-hosted Microsoft Foundry**

`ENABLE_TOOL_SEARCH` can't turn on Claude Code's tool search for Microsoft Foundry deployments hosted on Azure. Tool search defers Model Context Protocol (MCP) tool definitions until Claude needs them, and these deployments reject it server-side. Because the refusal originates in the deployment itself, the variable can't override it. Claude Code notices the rejection and loads the MCP tools upfront for that deployment.